Twenty turns into a light chat about a family tree, a genealogy assistant on Claude Fable 5.1 is asked to untangle conflicting census records. The developer's code raises the request's top-level `output_config.effort` from `low` to `high`, but the answers look much like the earlier ones.

On Claude Fable 5.1, a top-level change partway through a conversation steers the model less reliably. Its previous replies were written at the old level, and it tends to stay consistent with them. Per-message effort, in beta on the Claude API, is the better tool. The top-level value stays at `low`, the request carries the `mid-conversation-output-config-2026-07-01` header, and an empty system message follows the user's new question:

```json
{"role": "system", "content": [], "output_config": {"effort": "high"}}
```

This route also preserves the cached prefix, which a top-level change can invalidate in whole or in part.